**The certificate path is displayed, yet certificate errors continue**

Rafael supports developers at a logistics firm. One of them sends a copy of Claude Code's status output with the company certificate's path listed, and says the setup must be fine. Certificate errors keep appearing anyway.

The **Additional CA cert(s)** row in `/status` only shows the path held in `NODE_EXTRA_CA_CERTS`, the variable that points Claude Code at a custom certificate authority file. It doesn't check that the file loaded. The **mTLS client cert** and **mTLS client key** rows differ, because they appear only after a successful load.

Rafael asks the developer to run `claude --debug` and open `~/.claude/debug/<session-id>.txt`. A successful load looks like this:

```text
CA certs: Appended extra certificates from NODE_EXTRA_CA_CERTS (/etc/ssl/certs/corp-ca.pem)
```

An unreadable file gives a `Failed to read` or `Failed to load` line with the reason.